When a customer tells Ingrid's helpdesk team that a call "is bad", the team cannot tell whether the problem is going out from the customer's PC or coming in. Ingrid maintains their Windows client and wants a diagnostics panel that separates the two directions. The Zoom Meeting SDK for Windows has three meeting service methods for this: `GetVideoConnQuality`, `GetAudioConnQuality` and `GetSharingConnQuality`. Each takes a boolean. Passing `true` returns the quality of what the local user is sending, and passing `false` returns the quality of what the local user is receiving.

```cpp
ConnectionQuality sentQuality = meetingService->GetAudioConnQuality(true);
ConnectionQuality receivedQuality = meetingService->GetAudioConnQuality(false);
```

These methods report on the local user only, meaning the person running the app. For other participants, the service quality example in the Zoom plugin of Anthropic's knowledge-work-plugins repository uses a separate callback, `onUserNetworkStatusChanged`.